**Budgeting question: does pairing the medicine dosing prompt with web search cost me anything extra per kids' dose question?**

Yes, in both time and money. The medication dosing blocks, which are model-specific `<medical_guidance>` sections for the system prompt, tell Claude to do two things for a children's medicine when web search (such as the web search tool) is available. First it finds the product's label. Then it confirms that label against an official copy, with DailyMed given as an example.

All of this happens before Claude replies, so plan for added latency and search costs on those questions. On Claude Sonnet 5.6 and Claude Opus 5.6 the lookup is worded to cover only medicines that weren't prescribed, and the Claude Haiku 4.5 block rules out looking up a dose for a prescribed children's medicine.